A new hire at an online bookshop has inherited a checkout service. He does not know which charts exist for it, where their data comes from, or what its metrics and logs show, and he wants to find out from Claude Code.

Four tool categories in the Grafana (self-hosted) plugin for Claude Code match these questions. The Dashboards tools search, summarize and patch dashboards, so he can find the checkout charts and get a summary. The Datasources tools list and retrieve datasources. The Prometheus tools handle query execution and metric exploration, and the Loki tools handle log and metric analysis. Reading works with a service account token that has the Viewer role. Write operations, such as patching a dashboard, need the Editor role.